An admin screen for a veterinary-supply ordering agent needs a dropdown of models that may reorganize the agent's saved notes. The developer wants only valid choices in it.

The feature is Dreams, in research preview on Claude Managed Agents, which rebuilds a memory store from the store and past sessions. Whichever `model` is passed when the dream is created runs the dreaming pipeline, and only select models are supported:

- Haiku: `claude-haiku-5-5`
- Sonnet: `claude-sonnet-5-6`, `claude-sonnet-5-5`, `claude-sonnet-5`, `claude-sonnet-4-6`
- Opus: `claude-opus-5-6`, `claude-opus-5-5`, `claude-opus-5`, `claude-opus-4-8`, `claude-opus-4-7`
- Fable: `claude-fable-5-2`, `claude-fable-5-1`, `claude-fable-5`

Those thirteen IDs make up the dropdown. The selected value goes to `client.beta.dreams.create()` in the Python SDK as a string, for example `model="claude-sonnet-5-6"`.